**Model or harness: which one does Balyasny credit for its production results?**

Both. Charlie Flanagan, Chief AI Officer of Balyasny Asset Management (BAM), divided the roles in an interview Anthropic published on September 17, 2026. Claude Fable 5 contributes the reasoning, synthesis and multi-step problem-solving. BAM's harness, the system the firm built around the model, provides the workflow design, approved data and tool access, retrieval context, permissions, monitoring and human-review controls. Flanagan did not rank one above the other. His conclusion was: "Both are necessary for a production-quality result."